**Sorry, I'm new to all this. I want to find everyone called Maria in our Zoom account using the REST API. Can I just ask Zoom for users with that first name?**

Not always. The Zoom plugin in Anthropic's knowledge-work-plugins GitHub repository has a user management doc in its rest-api skill, and that doc warns that "search by first name" is not always supported as a direct filter in the Zoom REST API. Where it isn't, you may need to page and filter client-side. Paging means fetching the user list one batch at a time. Filtering client-side means that your own code checks each returned user and keeps the matches, here the users whose first name is Maria.